**Switching modes and models from the keyboard in Claude Code**

Shift+Tab steps through permission modes in Claude Code's chat input by triggering `chat:cycleMode`. Meta+P brings up the model picker, an action named `chat:modelPicker`. Fast mode turns on or off with Meta+O (`chat:fastMode`), and extended thinking with Meta+T (`chat:thinkingToggle`). To dismiss the `ultracode` keyword in the current prompt, or to restore it, press Meta+W, which runs `chat:workflowKeywordToggle`. All five are default bindings in the `Chat` context.